Picking a primary model for a Claude Managed Agents agent also decides whether system context can be appended mid-session. In the Sonnet line the capability begins with Claude Sonnet 5.5, which leaves Claude Sonnet 5 out, and in the Opus line it begins with Claude Opus 4.8. Claude Haiku 5.5 qualifies, as do Claude Fable 5, Claude Fable 5.1, Claude Fable 5.2, Claude Mythos 5, Claude Mythos 5.1 and Claude Mythos 5.2. The event gated by this list is `system.message`.